**The two JavaScript PDF libraries in the claude-agent-sdk-demos PDF skill, pdf-lib and pdfjs-dist, are both MIT, aren't they?**

Only one of them is. According to the license list in the PDF skill's REFERENCE.md, in the research-agent demo of anthropics/claude-agent-sdk-demos, pdf-lib is under the MIT License, but pdfjs-dist is under the Apache License. Each shares its license with one other tool on that list: pdfplumber is the other MIT entry, and qpdf is the other tool given the plain Apache License. So the pairing is pdfplumber and pdf-lib for MIT, and qpdf and pdfjs-dist for Apache.